# Anatomy of a message in MCP Sampling

Sampling is the Model Context Protocol (MCP) feature that lets a server ask the client to obtain a completion from a language model, so the server needs no API key of its own. It is deprecated as of protocol version `2026-07-28`. New implementations SHOULD NOT adopt it, and existing ones SHOULD migrate to integrating directly with LLM provider APIs. The rules below apply to code that still uses it.

A sampling request carries a list of messages. Each message MUST have two fields: `role`, which is either `"user"` or `"assistant"`, and `content`, which holds either one content block or an array of blocks.

A block's `type` value says what it carries, and there are five: `text`, `image`, `audio`, `tool_use` and `tool_result`. The simplest is text:

```json
{ "type": "text", "text": "The message content" }
```

Image and audio blocks share a different layout. The payload goes in `data` as a base64-encoded string, and `mimeType` names its format:

```json
{ "type": "image", "data": "base64-encoded-image-data", "mimeType": "image/jpeg" }
```

```json
{ "type": "audio", "data": "base64-encoded-audio-data", "mimeType": "audio/wav" }
```

The five types cannot be combined freely. A user message that contains tool results MUST contain only tool results, with no text, image or audio alongside them. That constraint keeps messages compatible with provider APIs that use dedicated roles for tool results, such as OpenAI's "tool" role and Gemini's "function" role.

One more rule concerns lifetime. The message list belongs to its own request, and it SHOULD NOT be retained between separate sampling requests.